Fundraise Up for Organizations, a plugin in the Claude marketplace, has three tools each for donations, recurring plans and supporters. The donation tools are `get_donation`, `get_donations` and `get_donations_stats`. The recurring plan tools are `get_recurring_plan`, `get_recurring_plans` and `get_recurring_plans_stats`. The supporter tools are `get_supporter`, `get_supporters` and `get_supporters_stats`. Its tool list also includes `get_campaign` and `get_company_info`.